**Q: Do Parcha's customers have to set up their own compliance flows in some elaborate workflow builder?**

Not according to Parcha CTO Miguel Rios Berrios. In Anthropic's customer case study, he says that adding the Claude Agent SDK to Parcha's platform means the product "can now adapt to each of our customers' unique needs on the fly, without the need to use a complex workflow editor." He describes a long-standing challenge behind the change: Parcha, which provides AI customer due diligence for banks and fintechs, had found it hard to scale its product to capture all the unique workflows of every fintech or bank, and this limited the types of customers it could serve. He says the Agent SDK lets Parcha unlock more use cases and customers than before.